A developer leaves a Ruby script running to tag thousands of museum catalogue entries with Claude. She authenticated with `ant auth login`, the sign-in command of the `ant` command-line tool, and created the client with `Anthropic::Client.new`. The calls succeed for a while, then begin failing with a 401 although the code has not changed.

The cause is how the `anthropic` Ruby gem treats that sign-in. Through at least version 2.22.0, the client reads an `ant auth login` sign-in but never renews it. The token has a time limit, which `ant auth status` shows as `expires`. Once that time has passed, Claude API calls from the gem are rejected with a 401.

She confirms the diagnosis by running `ant auth status` and checking that `expires` lies in the past. Running `ant models list` renews the sign-in.